# Questions about user consent for skills served over MCP

These answers concern host applications that implement the MCP Skills extension (`io.modelcontextprotocol/skills`), which delivers Agent Skills (a `SKILL.md` file plus optional supporting files) from MCP servers.

**A skill lists `allowed-tools`. Does the host grant those permissions on load?**
Not on its own. Skill content must be treated as untrusted input. A permission grant like `allowed-tools` takes effect only with explicit user approval, given per skill.

**Can the host run code that ships with a skill?**
Only under the same rule. Host-side code execution needs the user's explicit approval for that skill.

**An approved skill contains another skill in a subdirectory. Is the inner one approved too?**
No. The host must get fresh user consent before it activates a nested skill. The inner `SKILL.md` can be read as supporting content, and that read activates neither the nested skill nor its frontmatter.

**How does approval work when the server generates the content?**
Generated content without stable digests is marked `"resources": "dynamic"` in the skill entry, the description of a skill that `skills/list` and `skills/get` return. A host may decline such a skill. If it accepts, frontmatter verification remains mandatory, and a persisted approval must not be read as permission for whatever content the server produces later.

**Could a second skill take the place of a familiar one by using its name?**
Not silently. Hosts are required to prevent skills that share a name from replacing one another unnoticed.